**What does moving from the Messages API to the Claude Agent SDK actually take off my to-do list?**

*I've got a working research agent on the Messages API and I'm curious whether switching buys me anything real.*

Two things come off the list. On the Messages API, you write the agent loop (the code that cycles the agent through its steps) and you run your own tools. The Claude Agent SDK provides both the agent loop and tool execution.

One thing stays: you still operate the process in which the SDK runs. Keep in mind that the Messages API is the path with the most control, so switching offloads work and gives up some of that control. To have Anthropic host the runtime as well, look at Claude Managed Agents.